**So I'm wiring up a Zoom Contact Center video screen in my Swift app, and I'm not sure whether to initialize the service every time the user taps the button or only sometimes. What do the examples do?**

They initialize conditionally. In the Zoom plugin's Contact Center iOS examples, found in Anthropic's knowledge-work-plugins repository, `initialize(with: item)` runs only when the service's `status == .initial`, and the delegate is assigned before that check. The video pattern shows the order, with `item` being the `ZoomCCItem` that configures the channel:

```swift
let video = ZoomCCInterface.sharedInstance().videoService()
video.videoDelegate = self
if video.status == .initial {
    video.initialize(with: item)
}
```

The chat and scheduled callback patterns follow the same sequence: set the delegate, test for `.initial`, then initialize. A service in any other status skips the call.